**Q: Is a stray #N/A acceptable in a workbook built with the xlsx skill from the claude-agent-sdk-demos Excel demo?**

No. The `xlsx` skill in Anthropic's claude-agent-sdk-demos repository says every Excel model must be delivered with zero formula errors, and #N/A is one of the errors it names. The full list is #REF!, #DIV/0!, #VALUE!, #N/A and #NAME?.

This requirement sits among the skill's rules for all Excel files, so it is not limited to financial models. A single cell showing any of those five values means the deliverable falls short of what the skill asks of Claude.